A long conversation history, heavy images or a very large document can push a Claude API request past its size limits. Each has a remedy: cut the history down, resize or compress the images, and break the document into chunks. When the body is over the maximum size, or the image data is too big, the API responds with HTTP 413 and the type `request_too_large`.